# The function signature as schema: `@beta_tool` in the Anthropic Python SDK

Claude learns what arguments a tool accepts from an input schema. In a hand-written agent, the developer types that schema as an `input_schema` JSON object in one place and implements the tool in another. The Python SDK offers an alternative for use with the tool runner, the beta feature that executes the tool loop through `client.beta.messages.tool_runner()`. Its `@beta_tool` decorator converts an ordinary function into a runnable tool and derives the schema from the signature, which leaves no JSON schema to write.

```python
import json

from anthropic import beta_tool


@beta_tool
def create_calendar_event(
    title: str,
    start: str,
    end: str,
    attendees: list[str] | None = None,
    recurrence: dict | None = None,
) -> str:
    """Create a calendar event with attendees and optional recurrence.

    Args:
        title: Event title.
        start: Start time in ISO 8601 format.
        end: End time in ISO 8601 format.
        attendees: Email addresses to invite.
        recurrence: Dict with 'frequency' (daily, weekly, monthly) and 'count'.
    """
    if attendees and len(attendees) > 10:
        raise ValueError("Too many attendees (max 10)")
    return json.dumps({"event_id": "evt_123", "status": "created", "title": title})
```

Four conventions make this the idiomatic form. Each parameter has a type hint, and the optional ones default to `None`. The docstring opens with a description and then documents every parameter under `Args:`. The return value is a `str`, produced here by `json.dumps`. Failure is a plain `raise`, because the tool runner wraps errors internally.

For a two-tool calendar agent on `claude-opus-5-6`, the runner version prints the same answer as the manual multi-tool loop. It takes about half as many lines, contains no loop of its own, and keeps the schema beside the code that implements it.